`limited` networking with nothing in `allowed_hosts` is one explanation when a Claude Managed Agents agent has `web_search` and `web_fetch` enabled yet receives no page and no search result. In this mode the web tools can contact only listed hosts, so an environment that lists none leaves them without a destination. The remedy is to add the sites that the job reads to `allowed_hosts`. Doing so has a side effect to keep in mind: each host you add is opened to the sandbox itself, in addition to the web tools.